Oliver assembled his lesson-planning plugin on a Mac, a colleague added images from a Windows PC, and neither noticed the hidden files that came along. The validation report in the developer portal now has a blocking message that begins "This is a macOS or Windows system file".

The Claude plugin directory blocks a submission when the plugin folder, the one containing `.claude-plugin/plugin.json`, holds any of these entries:

```
.DS_Store
Thumbs.db
desktop.ini
__MACOSX
```

The wording changes with the stage. Validation shows the system-file message, while the scan that runs after submission on each new commit titles the finding **Files in the repository the scanner won’t accept**. Oliver deletes the entries from the plugin folder and pushes. Because the report covers only the commit it read, he then selects **Re-validate** on the **Source** step.